**Worked example: a budget review with Pinterest Ads Optimizer - Automations.app**

Suppose a marketer who runs Pinterest Ads has two questions before a budget discussion. Does the revenue that Pinterest reports match the business's other records, and is the budget pacing well? Pinterest Ads Optimizer - Automations.app, a plugin in the Claude marketplace on claude.com, has a skill for each. Its listing offers 12 Pinterest Ads skills, all described as read-only, whose coverage spans testing, budget pacing, attribution, Performance+, Shopping, keywords, creative and campaign audits. This example uses two of those areas, attribution and budget pacing.

**Question 1: do the numbers agree?**
The marketer turns to `pinterest-ads-attribution`. To reconcile two reports is to compare them and account for how they differ. This skill reconciles Pinterest Ads conversion and revenue reporting with one of two outside references: GA4 (Google Analytics 4) or aggregate order data. A marketer without GA4 figures can therefore compare against aggregate order data instead.

**Question 2: how is the budget pacing?**
Budget pacing refers to the rate at which a budget is spent. The skill `pinterest-ads-budget-pacing` reviews that pacing for Pinterest Ads and then proposes budget scenarios that are capped. The listing's wording is "Review Pinterest Ads budget pacing and propose capped budget scenarios without changing spend."

**Result**
The marketer comes away with a reconciliation of conversion and revenue reporting, a pacing review, and proposed capped scenarios. The pacing skill has not changed spend along the way, which is consistent with the read-only description that the listing gives to all 12 skills.